**There's a chore I repeat with Claude on a regular basis, and I'm tired of kicking it off by hand. Can it just happen on its own?**

Yes, in Claude Cowork, the mode in which you delegate a job and Claude works across your files and tools. Cowork tasks can run on a schedule that you set, so recurring work happens without you starting it. Scheduling is one of the things that only Cowork can do. Claude Chat is a conversation in which you are present for every turn, and it does not run tasks on a schedule. For your recurring chore, make it a Cowork task and set the schedule that you want.